Two AWS-related platforms serve Claude Fable 5.2, and they name it differently. Claude Platform on AWS takes the short form, which it shares with the Claude API, Microsoft Foundry, and both the Google managed and Anthropic managed versions of Claude Models on Google Cloud:

```
claude-fable-5-2
```

Amazon Bedrock (bedrock-runtime) alone adds a prefix to that string:

```
global.anthropic.claude-fable-5-2
```